# Troubleshooting: a local MCP server that curl or Claude Code can't use

These entries apply to a local Streamable HTTP MCP server written in JavaScript with the MCP TypeScript SDK. An MCP server gives Claude tools to call. This one lives in `server.mjs` in a folder named `mcp-quickstart`, and it is registered with Claude Code, Anthropic's command-line coding tool, under the name `quickstart`.

**`failed to listen on 3000` at startup.** Running `node server.mjs` should print `quickstart-server listening on http://localhost:3000/mcp`. The failure message appears instead when a different program already occupies port 3000. Stop that program, then start the server again. Once it is up, give it a terminal of its own and run everything else in a second window.

**`406 Not Acceptable` from curl.** The POST is missing its `Accept` header. `Content-Type` alone is not enough, so send both:

```bash
-H 'Content-Type: application/json' \
-H 'Accept: application/json, text/event-stream'
```

**`claude mcp list` shows an error for the server.** This command does more than print names, because Claude Code connects to every registered server to check its health. A healthy entry reads:

```text
quickstart: http://localhost:3000/mcp (HTTP) - ✔ Connected
```

When an error appears in place of `✔ Connected`, go to the first terminal and confirm that `node server.mjs` is still running.

**Claude Code doesn't see the server at all.** Check your working directory. By default `claude mcp add` writes its entry to local config for the project folder you ran it in, and Claude Code picks up the server only when launched from that folder. If you registered it from `mcp-quickstart`, change back into `mcp-quickstart` before running `claude`.